**What happens when a protocol step fails or is already done**

A failed step leads to a question for the user, retry or exit, and the current state gets saved so that work can resume later. Steps that the metadata lists as finished are passed over rather than repeated. Along the way the user is meant to see the line "Progress: [X/6] steps complete" plus an estimate of the time remaining. These are Claude's instructions for the full workflow of the clinical-trial-protocol skill, found in Anthropic's anthropics/healthcare repository on GitHub.